Otter, maker of an AI Meeting Assistant, moved to Claude from another large language model provider. Anthropic's case study says the decision followed a careful evaluation of three things: performance, cost and security. Changing platforms brought logistical work with it, yet Otter finished integrating Claude without pushing back its launch, according to the case study.